**Q: Hand-rebuilding tool additions after each summary is tedious. Any way to automate it?**

Yes. Add the `inline-tools-2026-09-15` beta header to the on-demand compaction request on the Claude API, alongside `compact-2026-09-04`. The returned `compaction` block then records the net tool changes from the summarized messages in a `tool_changes` field. They carry over on their own, so re-declare none of them.

Two requirements apply: return the block unmodified, and send `inline-tools-2026-09-15` on every request that includes it. Branch on the field's presence. A block without `tool_changes` carries no tool changes, and you restate its `tool_addition` and `tool_removal` blocks in a `role: "system"` message right after the new `user` turn of the first request using the block. Text system instructions need re-declaring either way.